**Can I read the secret back when I archive a credential?**

*My plan was to archive a vault credential on the Claude API and copy its token out of the response so I'd still have it. Will that work?*

No. The beta Archive a Credential endpoint (`POST /v1/vaults/{vault_id}/credentials/{credential_id}/archive`) returns a `BetaManagedAgentsCredential` object, which represents a credential stored in a vault, and sensitive fields are never returned in responses. The token won't be there to copy.

What comes back is descriptive information about the credential. Anthropic's example response includes its `id`, `vault_id`, `display_name`, `metadata` and timestamps, plus an `auth` object that shows only the authentication type and an MCP server URL.